pg-aiguide, a Claude marketplace plugin that gives an agent Postgres skills and documentation, provides two tools. The first is named `search_docs` and the second is named `view_skill`. These are the tools shown on the plugin's listing, which describes pg-aiguide as a way to search Postgres and Tiger docs and to learn database skills.